The finance analyst at a logistics firm sees that token prices dropped by up to 90% from Claude Haiku 4.5 to Claude Haiku 5.5 and pencils a 90% cut into the forecast for a shipment-audit agent. Some of that agent's requests carry very large manifests.

That forecast is probably too optimistic. On Anthropic's 79 scripted tasks run as Claude Managed Agents sessions, the token cost fell by about 75%, less than the prices did. About 5% of Claude Haiku 5.5's requests had prompts over 100,000 tokens, and such prompts pay higher long-context prices. That small share of requests carried 73% of Claude Haiku 5.5's cost. The costs were token costs at list prices with 5-minute prompt caching, excluding session runtime.

For a sounder estimate, the analyst should count the requests whose prompts exceed 100,000 tokens and price each request for its own prompt length.